`CLAUDE_CODE_DISABLE_NONESSENTIAL_TRAFFIC` doesn't follow the pattern of most on/off Claude Code variables. It disables nonessential network traffic, such as auto-updates and telemetry, for any non-empty value, and `0` and `false` are non-empty. Either of them therefore leaves the traffic disabled, as in this line:

```bash
export CLAUDE_CODE_DISABLE_NONESSENTIAL_TRAFFIC=0
```

To allow the traffic again, unset the variable entirely.